**`cache_control` beside `citations`**

`cache_control` is a field you add at the top level of a Claude API `search_result` block, next to `citations`. With the value `{"type": "ephemeral"}` it caches that search result so later requests can reuse it, which lowers cost and latency on repeated requests. The ordinary prompt caching requirements still apply, including minimum cacheable lengths.

```json
{
  "type": "search_result",
  "source": "https://docs.company.com/warranty",
  "title": "Warranty Terms",
  "content": [{ "type": "text", "text": "..." }],
  "citations": { "enabled": true },
  "cache_control": { "type": "ephemeral" }
}
```